Between the moment a memory-reorganizing job in Claude Managed Agents starts `running` and the moment its input store has been cloned, there is a short gap with no output store ID to read. A status of `running` is therefore no guarantee that the ID is present. The field affected is the `outputs` array of a dream (research preview on the Claude API), written `Outputs` in the C# and Go SDKs, which can briefly look like this:

```json
"outputs": []
```